# Briefing: Claude Managed Agents at Rakuten

**What happened.** When Anthropic released Claude Managed Agents, Rakuten shipped enterprise agents across four business functions: product, sales, marketing and finance. Anthropic's customer case study on Rakuten reports that each specialist agent was deployed within a week.

**How employees use them.** The agents plug into Slack and Teams. An employee assigns a task and gets back a deliverable such as a spreadsheet, slides or an app.

**What the agents do.** Yusuke Kaji, General Manager of AI for Business at Rakuten, said the agents manage long-running tasks across engineering, product, sales, marketing and finance. He described them generating apps, proposal decks and spreadsheets in sandboxed environments.

**Why a managed service.** Kaji's stated reason concerns infrastructure: "As agents become more capable, Managed Agents lets us scale safely without building agentic infrastructure ourselves, so we can focus entirely on democratizing innovation across the company."

**Effect on people.** In Kaji's words, "With Managed Agents, our power users become like Galileo, contributing across domains far beyond a single specialty or discipline."

**Fit with Rakuten's goals.** Kaji named speed and ROI (return on investment) as Rakuten's key metrics. He said the company judges success by how quickly it can deliver value to customers, and that the pace at which AI writes code is not the whole measure. He framed the goal as multiplying what each team can achieve rather than only automating tasks that already exist.